**Which event marks the Claude Meetings assistant being launched, and what ID do I key on?**

The event is `meeting_assistant_started` in the Compliance API activity feed, GET `/v1/compliance/activities`. It means the Claude Meetings assistant was started for a meeting on behalf of a member, so that it can join as a separate participant and write its notes to a Claude project. Key on `meeting_assistant_id`, the tagged ID of that one run of the assistant, which looks like "mtas_01HX...". The ID names the run, not the meeting or the member. A `meeting_assistant_id` field also appears on `meeting_assistant_stopped`, where it identifies the run that was stopped.